Section 9.1, "Statistical Hypotheses", of the NIH/FDA protocol template in Anthropic's clinical-trial-protocol skill asks for formal and testable null and alternative hypotheses for the primary and key secondary endpoints. The writer specifies the type of comparison, with superiority, equivalence or non-inferiority, and dose response given as examples. The time period for which each endpoint will be analyzed must also be stated. Separate slots are provided for Primary Efficacy Endpoint(s) and Secondary Efficacy Endpoint(s).